**How many rules must I make by hand before infrastructure as code takes over?**

*We have an infra repo with a GitHub Actions workflow. I'd like it to own our Claude Workload Identity Federation config.*

One is enough. Give that single trusted workflow the `org:admin` scope, and it can manage federation issuers and every workspace-scoped federation rule through the Admin API.

In the Claude Console, open the Workload identity page at `platform.claude.com/keys/workload-identity` and select **Connect workload**. Create a rule for the workflow, and under **Advanced rule options** set its OAuth scope to `org:admin`. The wizard then either creates a service account with the Admin organization role or asks you to choose an existing admin service account as the target. Match the rule to one exact workload identity, not a broad pattern.